**`between_tools`: two fixes for your own retry**

`between_tools` is a `thinking` type that Claude Sonnet 5.5 alone accepts:

```json
"thinking": {"type": "between_tools"}
```

When you retry a refused request yourself on a fallback model, either leave out `thinking` or set a type that the fallback model accepts. The fixes differ for a credit token, which redeems fallback credit. Setting another type loses the token. Leaving the field out preserves it, provided the refused request sent `server-side-fallback-2026-07-01`.